**Suppose Analytics Chat shows me which groups at my company use Claude the most, and then I want more detail. I'm assuming I have to restate the whole question from scratch each time?**

That isn't necessary. Follow-up questions in Analytics Chat keep the context of the conversation, so you can drill into the data without starting over. Analytics Chat is the Claude Enterprise feature for asking plain-language questions about your organization's usage. After it answers which groups are most active, your next question can build on that answer, and Claude carries forward what you were already discussing.